A yoga studio owner moved her contact list into Zoho CRM and now wants to call the oldest inquiries first. Looking closer, she sees that every open lead was apparently created at the same second.

According to `crm-of-record.md` in Anthropic's Small Business plugin, this can happen: every open Zoho lead can carry the same `Created_Time` to the second. It is a bulk-import stamp, not a group of leads that arrived at once, and lead age computed from it is meaningless.

The file names the same trap in HubSpot's `createdate` and Shopify's `createdAt`, and states the principle: "the date a record was imported is not the date the relationship started." Skills are therefore told to check whether the timestamps are suspiciously identical before scoring anything on age. For the studio, `Created_Time` can't show which inquiry is oldest.